Management at a civil engineering consultancy decides that the whole surveying team should get a higher default Claude budget, and that an old company-wide default should go. A developer sketches two API calls to do both.

Neither change can be made through those Spend Limits API calls. On Claude Enterprise, seat-tier, group, and organization-level default limits are configured in claude.ai settings. `POST /v1/organizations/spend_limits` accepts only `scope.type: "user"`, so it cannot set a default. `DELETE /v1/organizations/spend_limits/{spend_limit_id}` removes only per-user overrides and cannot delete seat-tier, group, or organization rows.

An administrator should therefore edit the defaults in claude.ai. The developer can then confirm the result with `GET /v1/organizations/spend_limits/effective`, which shows each member's effective limit and its `source` in the hierarchy. That check needs an Enterprise Admin API key with `read:spend_limits`. The API excludes Claude Console organizations.